**Q: Security review flagged that every resource in our Anthropic Terraform config runs with org-level access. What's the recommended split?**

Give each provider block only the access it needs. For a Claude API configuration that holds both organization resources and Managed Agents resources, that means two blocks:

- **The default block**, which has no alias, runs with a workspace credential. Every resource without a `provider` line uses it. At a terminal it uses the active `ant` profile, so make that a workspace login.
- **An aliased block**, whose `profile` argument names the organization-level profile. Each organization resource or data source names this block in its `provider` line.

The aliased organization block can't set `workspace_id`. Also, the workspace that the default block's credential acts in must exist before you plan.